While on call, Farah searches the Claude apps gateway's logs for a developer's email address to learn why his requests were turned away. The rejection records don't mention him at all.

That is expected. The gateway's `auth.denied` and `access.denied` audit events, single-line JSON records on stderr, are written when no user identity exists. They carry the reason and the client IP, and `auth.denied` adds the request path. Farah should search by address instead.

Two `access.denied` reasons change what the event holds. With `xff_unparseable`, the event also carries the `X-Forwarded-For` header entry that couldn't be read. With `client_ip_unknown`, the event carries no client IP, because the connection had no peer address while an `access_control` list was set. A search by address will miss those events, so she finds them by reason.